Three checks come before planning to cut reasoning from Claude API requests. Does the chosen model accept the setting at all, given that some reject it? Is it accepted at the effort level in use, since support covers only some levels? Does the conversation rely on per-message effort (effort varied between user turns), which may not combine with it? These questions apply both to thinking off and to turning off only up-front thinking.